A developer pairing with Claude Opus 4.8 through a long interactive coding session may see two effects at once. Token usage goes up, and instruction following, coding capabilities, and coherence across the long horizon of the session can get better. Both trace to the same model behavior, which is the extra reasoning that Claude Opus 4.8 does after user turns.